**Code intelligence in Claude Code**

Code intelligence connects Claude to a language server. In Claude Code, it loads type errors and warnings after each file edit, and it loads definition, reference, and type information on demand when Claude looks up a symbol. Its context cost is low, and net context use can go down because symbol lookups often replace broad file reads. The LSP tool stays inactive until you install a code intelligence plugin for your language.